`Anthropic::Errors::APIConnectionError` and its subclass `APITimeoutError` expose `cause` in the Anthropic Ruby SDK. It holds the underlying exception, so reading it shows why a connection to the Claude API failed or timed out. More broadly, the SDK raises a subclass of `Anthropic::Errors::APIError` whenever it can't connect or the API returns a 4xx or 5xx response.

```ruby
begin
  anthropic.messages.create(
    max_tokens: 1024,
    messages: [{role: "user", content: "Hello, Claude"}],
    model: :"claude-opus-5-6"
  )
rescue Anthropic::Errors::APIConnectionError => e
  puts e.cause
end
```